Hana Sato, a data analyst, wrote a small Model Context Protocol (MCP) server that exposes her spreadsheets to an AI client on her own laptop. She copied a startup setting of `0.0.0.0` from a tutorial and skipped logins, reasoning that nobody else knows the server exists.

That setup goes against two recommendations for MCP's Streamable HTTP transport. When running locally, a server SHOULD bind only to localhost (`127.0.0.1`) rather than to all network interfaces (`0.0.0.0`). A server SHOULD also implement proper authentication for all connections. A third protection is mandatory: the server MUST validate the `Origin` header on all incoming connections.

Without these protections, attackers could use DNS rebinding to interact with a local MCP server from remote websites. Hana changes the bind address to `127.0.0.1`, adds authentication and turns on `Origin` validation.